**Newer or older? An auction house picks a direction**

An auction house has an agent that types lot descriptions into a legacy catalog program by operating the screen. Its request declares the tool type `computer_20250124`, and after a model change the Claude API returns a 400 error saying that the model doesn't support that tool type.

Computer use, the feature behind the agent, comes in versions, and the request must carry one that the model accepts. Two routes exist:

* **The computer use toolset.** On a model that supports it, replace `computer_20250124` (or `computer_20251124`) with `computer_toolset_20260801`. The rename is only the first step, and the other changes in the migration from `computer_20251124` must follow.
* **An earlier tool version.** Send the version listed for both the model and the platform in use. Such a version might not exist for a given pairing.

Adding the rejected version's beta header is not a third route, since the 400 persists with it.